**To move a HubSpot deal to another stage, I write the stage's label into `dealstage`, don't I?**

No, you write the stage's `id`. The HubSpot plugin's API reference in anthropics/claude-tag-plugins states that the `id`, not the `label`, is the value written into a record's `dealstage` or `hs_pipeline_stage` property.

A pipeline stage object has four fields: `id`, `label`, `displayOrder` and `metadata`. The content of `metadata` depends on the object type. For deals it is `{probability}`, and for tickets it is `{ticketState}`, which is either `OPEN` or `CLOSED`. To find the right `id`, read the pipelines and their stages with `GET /crm/v3/pipelines/{type}`, where `{type}` is `deals` or `tickets`.